**Filling in a feature matrix: what goes in the memory tool row?**

*My columns are models, API, platforms and data handling.*

For Claude's memory tool, which stores files that persist across conversations, the models column reads "all": every model supports it through the Messages API. Platforms are the Claude API, Amazon Bedrock (including bedrock-runtime), Claude Platform on AWS, Claude Models on Google Cloud (Anthropic managed and Google managed) and Microsoft Foundry.

Under data handling, calls to `/v1/messages` with the `memory` tool are eligible for HIPAA readiness. They are also eligible for zero data retention (ZDR), with a footnote that restrictions apply to Covered Models. Storage is client-side: your application keeps the memory files, so you decide how long they are retained.